Hannah administers developer laptops that carry several Claude Code versions. A script running `claude -p` with a mistyped slash name gets `Unknown command` on one laptop and a normal reply from Claude on another, and she suspects a broken configuration.

Version history accounts for the difference:

* Before v2.1.273, cloud sessions and cloud scheduled tasks answered an unmatched `/` name with `Unknown command` too.
* Before v2.1.274, cloud sessions and cloud scheduled tasks were the only sessions that sent an unmatched name to Claude.
* From v2.1.274, only an interactive terminal session answers `Unknown command`. Other sessions, including `-p` runs, Agent SDK applications, the Desktop app's Code tab and the VS Code extension's chat panel, send the prompt to Claude as a normal message with a note that the command didn't run.

Hannah should compare versions first; the laptop printing `Unknown command` for a `-p` run fits a release older than v2.1.274.